Where does an edit go when a PDF is changed from inside a Claude chat? For one plugin in the Claude marketplace, the listing answers that it is saved straight back to the file on the user's machine. The claim covers every edit, and the user does not have to leave the chat for it to happen. The plugin described this way is Nutrient PDF Editor.